**Q: I maintain an MCP server that has to talk to both older and newer clients. Will the SDKs rip out session ID generation entirely now that sessions are being removed?**

No, provided the SDK supports multiple protocol versions. Under SEP-2567 (Sessionless MCP via Explicit State Handles, created 2026-03-11), such Model Context Protocol SDKs keep the code path that generates session IDs for older protocol versions. What changes is reachability: when the negotiated protocol version is the one SEP-2567 introduces, that path cannot be reached and no session ID is generated. The negotiated version therefore decides whether session IDs are possible, so avoid writing tools that count on one being present under the new version.